**Say our agency has thousands of scripts scattered across different teams. Does Jumpcut's ScriptSense help us find one that fits a very particular brief?**

It's designed for that. Besides writing script coverage, ScriptSense indexes all uploaded material and makes it searchable in a centralized database, which Anthropic's case study on Jumpcut describes as breaking down silos across large teams. When a studio or agent needs to meet a very specific content mandate, they can search across the thousands of scripts their teams have collected. Searches can go down to the level of subgenre, setting, theme, type of character or storyline.